Priya builds a tutoring assistant on the Claude API. Its memory store has filled up over a semester, and she has been thinking about writing a weekend script that goes through the store and old sessions and produces a better organized copy.

The Claude API's Dreams API already has a job for this. A dream is an asynchronous job that reads a memory store and past sessions, then writes a reorganized version of that memory store. By default the result goes into a new memory store, so Priya's original is not changed. Because the job is asynchronous, she checks on it afterward with `GET /v1/dreams/{dream_id}`, which shows its status, output memory store and token usage.

The Dreams API is in research preview. Its request and response shapes are volatile and may change without the deprecation period that applies to stable endpoints.